**Q: Self-hosted Agent Proxy machine (Claude Code) is probably compromised. What order do I shut things off in?**

Begin with the environment secrets: for each one, follow the steps for a suspected compromise, with one change, which is that you hold off on starting new runners. After that, work through the proxy itself:

1. Revoke the Agent Proxy key, in **Organization settings > Cloud environments**.
2. Shut down the old proxy.
3. Remove the access of the old proxy's cloud identity.

This cut-off is the first of three stages when more than the key may be exposed. Credential rotation follows, then a new proxy on a new VM or pod, and the new runners start last.